A researcher who wants to reach Benchling's scientific AI while working in Claude can do so through a connector built for that purpose. It brings that AI directly into Claude for research use. The entry is titled simply Benchling, and its address in the Claude marketplace is claude.com/marketplace/plugins/benchling.